**What the Compliance API reports about a chat file**

For a file referenced in chat messages, the Claude Compliance API can report its identifier (`id`), display name (`filename`), creation time (`created_at`), MIME type (`mime_type`), size (`size_bytes`) and stored hash (`md5`). It also reports the chats and messages the file is attached to (`claude_chat_ids`, `message_ids`) and the Microsoft Purview sensitivity labels the file had at upload (`purview_sensitivity_labels`). These nine fields make up the response of Get file metadata, `GET /v1/compliance/apps/chats/files/{claude_file_id}`.